Picture one Claude Enterprise MCP tunnel with two Helm installs in the same cluster, a stopped install, and a Docker Compose host that was added to an earlier one. Checking the tunnel's certificate authorities (CAs) after a setup token is revoked leaves none of these out. Each Helm install is addressed by its own name and cluster context, and each Docker Compose install by its own deployment directory. The added host uses its first host's CA. What you print from each is the CA fingerprint, which an Owner compares with **Certificates** on the tunnel's page.